One data-formatting error in a production application or agent can set off cascading failures, Anthropic notes. Its stated remedy is a guarantee that each response matches the exact structure the developer defines, which it says comes with no impact on model performance. That guarantee is structured outputs, released on the Claude Developer Platform for Claude Sonnet 4.5 and Claude Opus 4.1 in November 2025.